"Dogs That Don't Bark" is the name of Intuition Pump #7 in the scientific-problem-selection skill of Anthropic's Bio-Research plugin. Like the skill's other intuition pumps, it is a prompt for generating research ideas. It asks why something doesn't exist or occur, on the premise that "Absence can be as informative as presence." Its example questions include why some catalytically inactive enzymes persist through evolution and why certain cell types don't exist in certain tissues. The user is asked, "What absence puzzles you in your field?"